Five views of business growth compare best side by side on one screen, which is why an owner whose output preference is "Best for skill" receives a house-style HTML page, the same visual artifact used by default. Every view has its own panel and a status pill (good, warn or critical, with n/a as plain text). Stat tiles carry revenue trend, cost per lead and win rate, each with a comparison line. Tables with tabular-nums spend and revenue columns cover campaign return and product performance, and a final panel ranks the three actions. This layout comes from the growth-pulse skill in Anthropic's Small Business plugin.